A hospital administrator assumes that buying faster DNA sequencers will clear the backlog of undiagnosed children and is drafting a budget request on that basis. Professor Daniel MacArthur of the Centre for Population Genomics points elsewhere. Generating a sequence of all 3 billion letters of DNA is now straightforward, he said; the bottleneck is interpreting genetic variants, the DNA differences found in that sequence. The standard process depends on a small group of experts pulling together information from databases, clinical registries, published literature and computational predictions. MacArthur said this can take many hours per variant, and each patient may have multiple variants to assess. His summary was "It just doesn't scale." By his account, the administrator's backlog sits with expert interpretation time.